After adopting `ant apply`, a developer at a used-bicycle marketplace comes across the name `claude-lock.json` and wonders whether it belongs to some other tool. He is also writing a team cheat sheet from memory and wants the option names spelled correctly.

The file belongs to `ant apply`, the Anthropic CLI command that keeps Claude Platform agents, environments, skills, memory stores, vaults and deployments as version-controlled files. The name is exactly `claude-lock.json`.

For the cheat sheet, `ant apply` accepts these flags:

```
--dry-run
--yes
--force
--prune
--upgrade
--lock-file
```

Each begins with two hyphens, and the two-word ones, `--dry-run` and `--lock-file`, have a hyphen between the words. A flag follows the command, as in `ant apply --dry-run`. The reference for `ant apply` covers these flags along with `claude-lock.json`, so he should take each flag's description from there.